**Which PHP class do I build to set `clearAt`?**

*I remember any beta message accepting it, whatever the role.*

That no longer holds. In the Claude PHP SDK for API version `2026-10-21`, `BetaSystemMessageParam` is the only class that has `clearAt`, and the same is true of `outputConfig`. Build a `BetaSystemMessageParam` when you need either one. Take care with `BetaMessageParam::with()`: when the role is user or assistant, it drops both values, so they never reach the message. The enum moved along with the field, so update any reference to `BetaMessageParam\ClearAt` so that it reads `BetaSystemMessageParam\ClearAt`. The beta classes are in `Anthropic\Beta\Messages`.